**Q: My understanding is that `announce` in the Rootly plugin for Claude publishes a status update the moment it has written one. That makes me nervous as an incident commander. Is that how it works?**

No, there is a confirmation step in between. `announce` first drafts a stakeholder-facing status update for an active incident, and it posts that update only after explicit confirmation. Until the draft is confirmed, it is not posted. The plugin's marketplace listing calls `announce` useful for incident commanders who are pushing updates, and it names two kinds: updates to a public status page and internal updates.